# Worked example: following `GIT_SSL_CAINFO` through one session

An operator runs a Claude Code self-hosted environment (public beta on Team and Enterprise plans) behind a TLS-inspecting proxy that signs with a private certificate authority. The runner is on Claude Code v2.1.283, the first version with this handling, and its sessions use Anthropic-managed git, so their git traffic goes through Anthropic.

Two fixes are available. Installing the CA in the host's system certificate store would need no variable at all. The operator picks the other one and sets this in the runner's environment:

```bash
GIT_SSL_CAINFO=/etc/ssl/corp-ca.pem
```

**The runner clones.** For this session the runner writes a certificate file that combines the host's system CA bundle with the certificates in `corp-ca.pem`. Its clone and later fetches run without the variable and check Anthropic-managed git against that per-session file.

**Claude runs git in the session.** The variable has been replaced by configuration. `http.sslCAInfo` names `/etc/ssl/corp-ca.pem`, and `http.<url>.sslCAInfo` entries direct checks of Anthropic-managed git to the per-session file. A `command` hook gets identical treatment because it starts with the session's environment.

**Other lifecycle hooks run.** The operator's `checkout` and `post-session` hooks inherit `GIT_SSL_CAINFO` untouched, still set to `/etc/ssl/corp-ca.pem`.

**A variation: the build fails.** Imagine that the runner's user can't read `corp-ca.pem`, or that the host lacks a system CA bundle. The runner then can't produce the per-session file. It logs a `[runner:warn]` line containing `did not build the certificate file`, followed by the reason, and git falls back to using the operator's file unmodified for Anthropic-managed git. The operator's next step is to correct the problem that the log line identifies.